# Memo to new backend engineers: what our Claude conversation store holds

You will be working on the table that saves conversations for our Claude Fable 5.2 assistant. That model uses preserved thinking: the Claude API ties each `thinking` block to the system prompt, tools and messages that preceded it, and an edit to that history either loses the later reasoning (`drop_block`) or fails the request (`error`). Four storage rules follow.

**We save wire bytes.** A row holds the `messages` array as it was sent and the assistant content as it was received. We never rebuild a request from ORM objects or dataclasses, and we run no "normalize" pass. Those round trips shift interior whitespace, reformat numbers, coerce keys and swap strings for blocks, and the check forgives only a short, defined list of differences.

**System messages are part of the transcript.** Each mid-conversation `role: "system"` message is written to the store and replayed on later requests, whether or not it is turn-scoped. Sub-agent transcripts get identical treatment.

**Expired reminders are not garbage.** A system message sent with `"clear_at": "next_user_message"` (beta `mid-conversation-system-clear-at-2026-08-21`) renders nothing after it clears and costs no input tokens. A cleanup job that removed these rows would save nothing and would break the thinking, because the check still covers them. They stay byte for byte.

**Unstable content gets a `file_id`.** An attachment that would be fetched again from a URL, or encoded again on upload, could arrive with different bytes on a later turn. We reference such content through the Files API, which keeps it stable. Do not plan token budgets around this: an image costs the same tokens by `file_id`, so the Files API does not act as an image cap.